Nadia's operations agent finds the right tool by name but has never seen which fields the tool requires. As a stopgap she pastes schemas into the prompt. Her Model Context Protocol (MCP) host is missing the inspect layer of progressive discovery, the step between searching for a tool and calling it.

Once the model identifies a candidate, it fetches the full definition (input schema, output schema, documentation) for that tool only:

```typescript
get_tool_details({ name: "salesforce_updateRecord" });
```

In this example the result holds the tool's `name`, `description` and `inputSchema`:

```json
{
  "name": "salesforce_updateRecord",
  "description": "Updates a record in Salesforce",
  "inputSchema": {
    "type": "object",
    "properties": {
      "objectType": {
        "type": "string",
        "description": "Salesforce object type"
      },
      "recordId": { "type": "string", "description": "Record ID to update" },
      "data": { "type": "object", "description": "Fields to update" }
    },
    "required": ["objectType", "recordId", "data"]
  }
}
```

The model now knows that `objectType`, `recordId` and `data` are required, and no other tool's schema has entered the context.